**The advisor tool in Claude Code**

The advisor tool is a deprecated Claude Code feature that pairs the session's main model with a second, typically stronger model called the advisor. Claude consults the advisor at key moments of a task, such as before committing to an approach, when stuck on an error that keeps recurring, or before declaring the task complete. Control is split between user and model: the user chooses which model serves as the advisor, and Claude decides when to call it. The tool turns off in January 2027 unless it is explicitly re-enabled.